**Why "Always allow" was replaced by "Allow for this session" in Code**

Users in a Claude Desktop Code session, whether local, in WSL, or over SSH, could find that an MCP tool prompt showed "Allow for this session" and no "Always allow". Their scheduled tasks would also lack a lasting approval option unless `mcpScheduledTaskApprovalLifetimeDays` was at least one day. On third-party (3P) deployments, that pattern meant `mcpPersistentAlwaysAllowEnabled` was `false`; v2.42304.0, released 2026-10-15, made the key reach those Code sessions.